The routing tip in the Zoom plugin's team-chat button-actions example, part of Anthropic's knowledge-work-plugins repository, recommends stable action IDs for Zoom Chatbot API buttons. An action ID here is the `value` attached to a button in a message card, which the webhook handler uses to route a click. The example offers three IDs of this kind:

```
approve_request
reject_request
open_ticket:123
```